`OfString` is the variant of the `Container` union in the Anthropic Go SDK that passes back a code execution container id on its own. It applies when no Agent Skills are in use, for example on a `pause_turn` continuation or to keep files across Messages API requests. With skills loaded, the id belongs in `OfContainers`. The variant is non-beta.

```go
Container: anthropic.MessageCreateParamsContainerUnion{OfString: anthropic.String(id)},
```